**No mixing of tool results with other content in MCP sampling**

When a Model Context Protocol (MCP) server returns tool results through `sampling/createMessage`, the message carrying them has to hold tool result content blocks and nothing else. Adding a different content type to that same message breaks a MUST NOT rule from SEP-1577, "Sampling With Tools" (created 2025-09-30), a Final proposal kept as a historical record. The message type that the restriction applies to is `SamplingMessage`.